Consider a multiagent session in Claude Managed Agents whose coordinator allows `web_fetch` to reach `docs.example.com` and `arxiv.org`. A roster agent that it calls allows only `arxiv.org`, so that agent can fetch from `arxiv.org` alone. Adding another host to the roster agent's list would grant nothing unless the coordinator's current list and the lists of all calling agents also permit it. Blocked hosts accumulate across the same agents. This narrowing comes from intersecting `allowed_domains` and taking the union of `blocked_domains`.